The `cold-start-interview` skill in Anthropic's ip-legal (IP Counsel) plugin saves its result, the practice profile, at this path:

```
~/.claude/plugins/config/claude-for-legal/ip-legal/CLAUDE.md
```

Parent directories are created as needed. For its section scaffold the skill uses the template stored at `${CLAUDE_PLUGIN_ROOT}/CLAUDE.md`, and it instructs Claude to fill those sections with the lawyer's own words where possible. The plugin is part of the anthropics/claude-for-legal repository on GitHub.